**Design note: an approval policy for paused tool calls in Claude Managed Agents (Go)**

An agent running in a Managed Agents session can have a tool call held until the application decides on it. This occurs when the permission is `always_ask`, or when it is `auto` and no determination was made. With the beta API in the Anthropic Go SDK, the application sees the hold on the event stream: the event's `EvaluatedPermission` equals `anthropic.BetaManagedAgentsAgentEvaluatedPermissionAsk`.

The decision logic belongs to the developer. A convenient shape is a function that receives the streamed event and returns a boolean:

```go
func approve(e anthropic.BetaManagedAgentsStreamSessionEventsUnion) bool {
    // ask a person or apply your own rule; deny when unattended
    return false
}
```

Two strategies fit behind this signature. An interactive tool can put the question to a person, while a service can apply a rule of its own. When the program runs unattended, the answer should be a denial.

The calling code is arranged so that denial is the default. A confirmation's `Result` has two possible values, allow and deny. The variable begins as deny and changes only after `approve` returns true:

```go
current := stream.Current()
if current.EvaluatedPermission == anthropic.BetaManagedAgentsAgentEvaluatedPermissionAsk {
    result := anthropic.BetaManagedAgentsUserToolConfirmationEventParamsResultDeny
    if approve(current) {
        result = anthropic.BetaManagedAgentsUserToolConfirmationEventParamsResultAllow
    }
    confirmation := &anthropic.BetaManagedAgentsUserToolConfirmationEventParams{
        ToolUseID: current.ID,
        Result:    result,
    }
    // send confirmation as OfUserToolConfirmation
}
```

Either outcome is then reported to the session. The confirmation goes in the `OfUserToolConfirmation` field of an event passed to `client.Beta.Sessions.Events.Send`, with `current.ID` identifying the paused call.